**If the Managed Agents server drops preview chunks when it's busy, will users see sentences with holes in the middle?**

No holes. When the Claude Managed Agents server sheds live-preview deltas for an event, you receive a contiguous run from the start and then no further deltas for that event. The displayed text stops early rather than skipping ahead.

The guarantee is this: append each `delta.content.text` in arrival order, keyed by `(event_id, index)`, and the result is a prefix of `content[index].text` in the buffered `agent.message`. The prefix may be partial. A delta looks like this:

```json
{"type": "event_delta", "event_id": "sevt_01abc...", "delta": {"type": "content_delta", "index": 0, "content": {"type": "text", "text": "Here is the summary"}}}
```

Replace the prefix with the buffered message's content once that message arrives.